**Is there a way to look up other companies' ads from inside Claude instead of opening the Meta Ad Library in a browser?**

Yes. The Claude marketplace lists a plugin called Ad Library by Markifact, made by a developer named Markifact. With it, you can search the Meta Ad Library, which covers ads on Facebook and Instagram, and other ad libraries directly in Claude. Markifact's listing names Google, TikTok and LinkedIn as the other platforms where the plugin finds competitors' ads. It is a Markifact product offered through the Claude marketplace, and its page there has an "Add to Claude" button for installing it.